"Which outside libraries does this pull in?" asks the tech lead of a food truck locator, reviewing a plan to connect Claude to a menu server from four services written in C#, Go, PHP and Ruby. The plan says only that each service will open its own connection to the server.

Services that manage their own Model Context Protocol (MCP) connection can use the Anthropic SDK's client-side MCP helpers, which translate MCP types into Claude API types and rely on an MCP library in each of these languages. In C#, the MCP client comes from the official `ModelContextProtocol` package, added next to `Anthropic.Mcp`. In Go, the `mcp` subpackage builds on the MCP Go SDK. PHP's helpers use the official MCP PHP SDK, and Ruby's use the official `mcp` gem:

```bash
# PHP
composer require "anthropic-ai/sdk" "guzzlehttp/guzzle:^7" "mcp/sdk"

# Ruby
bundle add anthropic mcp
```